`baseline` and `v<N>` (`v1`, `v2`, ...) are the only directory names that the report builder accepts for variants in an eval built with `/claude-api build-eval` for a Claude app. The match must be exact. Names like `v1-better-prompt` or `variant_a` are silently ignored. A descriptive name for the variant goes in the first line of `change.md`, the file that explains what changed and why.